To collect its CMA work item on the claim path, a sandbox pod presents a projected service-account token as the bearer. A token lacking `authentication.kubernetes.io/pod-uid` does not pass, and neither does one belonging to any identity other than `system:serviceaccount:<namespace>:<sandbox service account>` or one that fails verification for the audience `cma-dispatcher`. The check guards `GET /work-item` when `-claim-mode` is `sandbox_claim`, and `cma-dispatcher` from anthropics/anthropic-cli runs it as a Kubernetes TokenReview.